Omar does his data work on a remote Linux machine that he reaches over SSH. He ran `claude mcp add --web` there to attach a remote MCP server to his claude.ai account as a connector, and no browser window appeared. He also has both a personal and a work login for Claude.

Nothing has gone wrong. Claude Code usually opens claude.ai in the browser for this command, but where none opens, as over SSH, Omar visits the link that the command prints.

The second login matters. On claude.ai he must use the account and organization that Claude Code itself is signed in to. The command prints both when it has them, so he can compare before he continues.

The command needs a claude.ai login and Claude Code v2.1.330 or later (Pro, Max, Ultra) or v2.1.332 or later (Team, Enterprise).